The Atomic Agents plugin, listed in the Claude marketplace, includes specialized agents for four kinds of work. Its listing names them as schema design, architecture planning, code review, and tool development. These agents are part of the development workflow that the plugin provides for building AI agents with the Atomic Agents framework, from which the plugin takes its name.